**Q: Are `--profile` and `ANTHROPIC_PROFILE` interchangeable in `ant`? I've always treated flag and env var as the same thing.**

Only partly. In the Claude Platform CLI, either form runs one command under another stored sign-in, and neither of these commands changes the active profile:

```bash
ant --profile other-ws models list
ANTHROPIC_PROFILE=other-ws ant models list
```

They diverge once `ANTHROPIC_API_KEY` or `ANTHROPIC_AUTH_TOKEN` is set. Either variable takes precedence over a profile named by `ANTHROPIC_PROFILE`, so the second line sends that credential instead. With the latest version of `ant`, the `--profile` flag makes API requests ignore both variables, unless you pipe a key or token to the command. When one of them is in your environment and you want the profile's credential, use the flag.